The `coordinator` type is the older type of the `multiagent` block in Claude Managed Agents (beta), and it holds the advisor, a model consulted mid-turn, as an entry in its `agents` list. To remove the advisor from such an agent, send the `multiagent` block again, still of type `coordinator`, without the advisor entry in `agents`. If the advisor was the only entry, send this instead:

```json
{"multiagent": null}
```